Security issues are easiest to fix when they are caught early, according to Anthropic, which describes keeping security reviews inside a developer's inner development loop. In Claude Code this takes two steps. The developer first has the issues identified and then asks Claude Code to implement fixes for each of them. The first step is performed by this command:

```
/security-review
```